**Would the downloadable report include a comment that the Security posture page hides from us?**

It would not. When the Security posture page in claude.ai hides an attestation's comment because of your organization's data-handling settings, all three routes are closed: the page itself, the report you download from the page, and the Compliance API. The limit covers everyone in the organization, so asking a colleague to open the page, export the report, or make the API call gets you no further.

The comment is still stored with its attestation even though none of you can read it. Clearing the attestation would delete it permanently, so contact your Anthropic account team first.